**Bringing back a collapsed mod band in Claude Code**

Ctrl+X then Ctrl+A, or its rebound replacement, collapses the band where Claude Code mods draw above the prompt; in fullscreen rendering, so does the `[-]` on the band's first row. While it's collapsed, hotkeys and `action` bindings can't press the buttons inside. The state lasts until the band is expanded or Claude Code is restarted. You can recognize it by a row starting with `▸ plugin panel hidden`, which names the keys that expand it (the same Ctrl+X, Ctrl+A sequence by default). Fullscreen rendering also lets you click that row.